`caption-message` is a live transcription event in the Zoom Video SDK for Web that fires when transcription text is received. The events reference in the partner-built Zoom plugin for Claude gives it eight fields: `msgId`, `text`, `userId`, `displayName`, `source`, `language`, `done` and `timestamp`. The `source` field is `'caption'` or `'translation'`. The boolean `done` is true for final text and false for interim text.

```typescript
client.on('caption-message', (payload: {
  msgId: string;
  text: string;
  userId: number;
  displayName: string;
  source: 'caption' | 'translation';
  language: string;
  done: boolean;  // true = final, false = interim
  timestamp: number;
}) => {});
```